Grading a brief against a rubric before the user receives it requires swapping one event: send `user.define_outcome` rather than `user.message`. Connecting the analyst to external data through an MCP server touches three places, namely the agent (`mcp_servers` plus `mcp_toolset`), a vault that holds the credentials, and the session (`vault_ids`). The Chat SDK × Claude Managed Agents quickstart in anthropics/claude-quickstarts lists these optional additions as its outcomes and MCP tools extensions.